A low-disk warning sends Anika hunting through her game project, where she finds `.claude/worktrees/` crowded with folders. For weeks she has dispatched and deleted background sessions in Claude Code's agent view (research preview, opened with `claude agents`). Deleting a session there removes the git worktree Claude created for it, but some worktree directories stay on disk.

Git handles most of the cleanup. From the project directory, she lists the leftover entries and removes each one by its path:

```bash
git worktree list
git worktree remove <path>
```

The list may not cover everything. Directories that git no longer recognizes don't appear in `git worktree list`, so Anika compares the output with the contents of `.claude/worktrees/` and removes those unlisted leftover directories herself. If git refuses a removal, Claude Code's guidance on cleaning up subagent and background-session worktrees covers that case.